**Q: Can I put `browser_toolset_20260801` in the tools of an agent on Claude Managed Agents?**

Not currently. `browser_toolset_20260801` and `computer_toolset_20260801` are client toolsets, meaning single `tools` entries that declare a fixed group of Anthropic-defined member tools for your application to run. They are Messages API tools and aren't available as agent tools in Claude Managed Agents at this time.

Claude Managed Agents has its own options: a built-in agent toolset, MCP toolsets and custom tools. If your design depends on the browser use or computer use toolset specifically, build that part on the Messages API, where your application executes each member call.